A construction firm's admin has just enabled **Plugin security scanning** for its Claude Enterprise organization. Project managers regularly add and tweak packaged instructions for estimating bids, and the admin needs to tell them which of their changes will be examined and for what.

Those packages are custom Agent Skills. Once the setting is on, automated scanning applies to Skills that members then upload or edit in claude.ai or Claude Cowork. A new bid-estimating Skill uploaded tomorrow falls within that scope, as does a later edit to it.

Each scan checks for signs of malicious behavior, which include:

- hidden code execution
- transfer of the organization's data to an outside service
- instructions that tamper with Claude's safeguards

The scan works alongside the manual review checklist, which reviewers still complete before deploying a Skill from a third party or an internal contributor.